An integrations developer maintains a server that plugs into Claude Code and changes what it offers while running. When his server gains a new capability mid-session, he would like Claude Code to pick it up without users disconnecting and connecting again.

His server is an MCP server, and Claude Code 2.1.0 added support for MCP `list_changed` notifications. These notifications allow MCP servers to dynamically update their available tools, prompts and resources without requiring reconnection. All three kinds of offering are covered: tools, prompts and resources. When his server's list changes, it sends a `list_changed` notification, and Claude Code 2.1.0 supports that signal, so the update arrives over the existing connection.